`custom_tool_use_id` ties a custom tool's output to the call that asked for it in Claude Managed Agents (beta). It goes in the `user.custom_tool_result` event that your client posts. For a subagent in a multiagent session, the call itself reaches you as an `agent.custom_tool_use` event cross-posted to the primary thread, the session-level event stream. The SDKs spell the field differently: `customToolUseId` in Java, `customToolUseID` in PHP, and `CustomToolUseID` in both C# and Go.